Reconnecting, for a C# client of Claude Managed Agents (beta), means opening a fresh event stream on an existing session after the old one ended or threw. A stalled stream surfaces as `TaskCanceledException`. Neither an early end nor an exception proves that the agent's turn is finished, so the user message must not be sent again. The client opens the replacement stream through `WithRawResponse`, then catches up from the session's status and event history.

```csharp
var events = client.Beta.Sessions.Events;
using var stream = await events.WithRawResponse.StreamStreaming(session.ID);
var status = (await client.Beta.Sessions.Retrieve(session.ID)).Status;
var history = (await events.List(session.ID)).Paginate();
```